**Claude Managed Agents: where does the advisor config go, and what fields does it take?**

It goes inside the agent's `multiagent` block, under the key `advisor`. The advisor is the model that the session's primary thread can consult mid-turn, and its configuration object has exactly two fields: `type`, set to `"enabled"` to turn it on, and `model`, holding the advisor's model ID. In Python, the value passed as `multiagent` to `client.beta.agents.create` can look like this:

```python
multiagent = {
    "type": "multiagent_20261001",
    "advisor": {"type": "enabled", "model": "claude-opus-5-6"},
}
```

Nothing else belongs in the `advisor` object. Note that `type` appears twice with different meanings: the outer one names the block's type, and the inner one switches the advisor on. Managed Agents is a beta feature.